To see cost at list price in the legacy Claude Enterprise cost report, before discounts apply, read `list_amount`. For the post-discount figure, which does not yet have credits applied, read `amount`. The unit in each case is fractional cents rather than dollars, and the value arrives as a string, not a number. Rows also carry `currency`, whose only value at present is `"USD"`. All three fields appear on the rows of `GET /v1/organizations/analytics/cost_report`, which needs a Claude Enterprise plan and the `read:analytics` scope.